**Q: I've drafted a competitor table for a pitch deck. What would the Pitch Agent's pitch-deck skill have me check about the data itself?**

A: Four things, according to `slide-templates.md`, the skill's content mapping reference in Anthropic's anthropics/financial-services repository. First, every competitor that appears in your source data should be represented on the competitive landscape slide. Second, feature comparisons should use consistent criteria across the companies. Third, the financial figures should come from comparable periods, and the matching verification question asks whether they are from the same time period. Fourth, the ✓ and × symbols in the table should be used both consistently and accurately.